A team building a website generator has Claude write whole HTML files into a `write_file` tool. The preview pane stays blank for a long time, because by default the Claude API buffers and validates each tool-input parameter before streaming any of it. Their customers run on different clouds, so they want one fix that travels.

Setting `eager_input_streaming: true` on the tool definition turns that buffering off, so fragments of the input stream as they are generated. The field is available for all models on the Claude API, Claude Platform on AWS, Claude Models on Google Cloud (Anthropic managed), Amazon Bedrock, Vertex AI, and Microsoft Foundry. One caution applies: older Bedrock deployments (Opus 4.5 / 4.6, Sonnet 4.0 / 4.5, Haiku 4.5) have returned 400 on it. The team should also validate the streamed input against the tool's schema before running the tool.